**Q: C# SDK, trying the compaction beta with Claude Opus 5.6. How high should the output limit be so the conversation summary fits?**

Set `MaxTokens` to at least 16,000. That is the name in C# and Go; Java and PHP call it `maxTokens`, and the API parameter is `max_tokens`.

Effort, the main control for how much the model thinks, changes the answer. At `xhigh` or `max` effort, raise the limit to at least 64,000 and stream the response.

Compaction, which is in beta, has the model write a summary of the conversation, and that summary needs room. In Anthropic's testing, Claude Opus 5.6 wrote longer summaries than Claude Opus 5.5 did, and with the limit at 4,096 it often returned no summary at all for a long conversation.